**Q: Which part of a request ties it to my company when a self-hosted Claude Managed Agents server calls the Claude API? I'd guess the `cma-server` value.**

The server's credential does that. On calls to the Claude API, the credential is what identifies your organization.

Your guess points at a value that can't do the job. `cma-server`, sent in the request body as `metadata.user_id`, is the same label on every self-hosted server, so it doesn't single out your deployment, your users, or your sessions. The `User-Agent` header is similar: it names the server software and its version, and the header itself doesn't identify your deployment. Anthropic can use both to count usage of self-hosted Managed Agents where calls reach it, but the link to your organization comes from the credential.